`chatway-ai-reply-assistant` is one of the skills in Shopify Customer Support by Chatway, a Claude marketplace plugin. It drafts and sends customer replies, drawing on two inputs: the conversation history and the user's Chatway knowledge base. Its description says to use it when asked to answer live chat conversations or support tickets, or to prepare reply drafts.